**Saved claude.ai logins and approval of Claude Code server-managed settings**

A claude.ai login saved by `/login` or `claude auth login` gives Claude Code one approval record per organization for server-managed settings, the configuration that organization Owners deliver centrally. The keyless Console sign-in works the same way. That single approval belongs to the account that approved most recently. In a session where Claude Code asks for approval, the security approval dialog comes back on either of two events: the settings that require approval change, or another account signs in to that organization.